**A read-only compliance key is low risk, surely? I was going to commit it to our private repo so the export script can find it.**

Don't commit it. In the Claude Compliance API, a Compliance Access Key with the `read:compliance_user_data` scope can read every chat, file, project and session transcript in every organization the key covers, including content the primary owner has not seen. A key that has `delete:compliance_user_data` can permanently delete chats, files, projects and code artifacts.

Treat these keys like production database credentials. Store them in a secrets manager, and never put them in source control or SIEM forwarder configuration. Console Admin API keys get the same handling. Have your export script fetch the key from the secrets manager.